**Interview question with a model answer: what a server-side fallback looks like in a Claude stream**

*Interviewer:* You are reading a streamed Claude Messages API response, and a server-side fallback occurs partway through. What does your code see?

*Candidate:* The overall order of events is the usual one. `message_start` comes first with a `Message` whose `content` is empty, content blocks follow, then at least one `message_delta`, and `message_stop` ends it. The fallback shows up among the content blocks, as a `fallback` block at each model boundary.

*Interviewer:* How do you assemble that block?

*Candidate:* There is nothing to assemble. A block runs from `content_block_start` to `content_block_stop` and can have any number of `content_block_delta` events between them, including none. The `fallback` block arrives whole. So do server tool results like `web_search_tool_result`, and `redacted_thinking` blocks, except when token estimates were requested. I place each block using its `index`, which matches its slot in the final `content` array.

*Interviewer:* Now add the `thinking-binding-controls-2026-08-01` beta header to the request.

*Candidate:* With that header, the `Message` inside `message_start` also carries an `input_transformations` array. After a mid-stream fallback, the array is sent a second time, on the final `message_delta`, and that copy holds the serving model's entries.

*Interviewer:* Which mistake would you expect here?

*Candidate:* Reading `input_transformations` once at the start and never looking again. After a fallback, anyone who wants the serving model's entries has to check the last `message_delta`.